**Q: Need the full `ICustomizedVideoContainerEvent` method list with signatures. Zoom Windows Meeting SDK v6.7.2.26830.**

Six methods are required in that version, per the Virtual Method Implementation Guide in the partner-built Zoom plugin for Claude. The interface is declared in `SDK/x64/h/customized_ui/customized_video_container.h` and is needed in Custom UI mode (`ENABLE_CUSTOMIZED_UI_FLAG`).

```cpp
class VideoContainerEventListener : public ICustomizedVideoContainerEvent {
public:
    void onRenderUserChanged(IVideoRenderElement* pElement, unsigned int userid) override;
    void onRenderDataTypeChanged(IVideoRenderElement* pElement, VideoRenderDataType dataType) override;
    void onLayoutNotification(RECT wnd_client_rect) override;
    void onVideoRenderElementDestroyed(IVideoRenderElement* pElement) override;
    void onWindowMsgNotification(UINT uMsg, WPARAM wParam, LPARAM lParam) override;
    void onSubscribeUserFail(ZoomSDKVideoSubscribeFailReason fail_reason, IVideoRenderElement* pElement) override;
};
```

In order, they report that an element's user changed, its data type changed, the container was resized, an element was destroyed, a window message arrived from the SDK's child window, and a video subscription failed for an element.